Only some agents should hold a given MCP server scope, yet Keycloak hands a role-less client scope to all agents of a self-hosted Claude Managed Agents deployment. The fix is one realm role per scope. The administrator attaches it to the client scope under **Scope**, then opens **Role mapping** for the user of each agent that has the scope and assigns it there and to no one else. Keycloak's automatically added `default-roles-` entry doesn't have to be removed from those users.